Team and Enterprise are the two plans that offer Claude Tag. An organization on either one can bring Claude into its Slack channels, where the integration runs as `@Claude` with admin-configured access and takes tasks assigned in threads. Someone asking which plan is needed to tag `@Claude` in Slack through Claude Tag should be pointed to a Team or Enterprise plan.